**Will deleting a session kill the scheduled task running in it?**

*We have a daily Claude Tag job in a channel. I was going to delete the session through the API to get rid of the job too.*

That won't remove it. Scheduled and run-once tasks in Claude Tag are called routines, and a routine isn't deleted along with the session it runs in. After a Compliance API deletion (beta endpoint, Enterprise plan with the API enabled), the routine can carry on in a new session, or it can be paused or turned off. Look at the **Scheduled work** tab to check the channel's routines. To delete the routine itself, have an Owner do it from that tab, or ask Claude in the channel where it was set up.